### `parentSettingsBehavior` in Claude Code

`parentSettingsBehavior` is a Claude Code setting that decides what happens to managed settings handed down by an embedding host process, meaning a program that launches Claude Code, such as the Agent SDK or an IDE extension. The question arises when an administrator has also deployed a managed tier of settings. The key has Managed scope only, so it belongs in the settings an organization deploys and not in a user, project, or local settings file. Claude Code reads it from the admin source that it selects by rank.